# Code review: a debug line in `makeNWSRequest`

This change touches the HTTP helper of a Model Context Protocol (MCP) weather server written in Go. The server uses the STDIO transport, so its JSON-RPC messages travel over standard output (stdout). The author added the first line of the function body. `UserAgent` is a constant set to `"weather-app/1.0"`.

```go
func makeNWSRequest[T any](ctx context.Context, url string) (*T, error) {
	fmt.Printf("requesting %s\n", url) // added
	req, err := http.NewRequestWithContext(ctx, http.MethodGet, url, nil)
	if err != nil {
		return nil, fmt.Errorf("failed to create request: %w", err)
	}

	req.Header.Set("User-Agent", UserAgent)
	req.Header.Set("Accept", "application/geo+json")

	client := http.DefaultClient
	resp, err := client.Do(req)
	if err != nil {
		return nil, fmt.Errorf("failed to make request to %s: %w", url, err)
	}
	defer resp.Body.Close()

	if resp.StatusCode != http.StatusOK {
		body, _ := io.ReadAll(resp.Body)
		return nil, fmt.Errorf("HTTP error %d: %s", resp.StatusCode, string(body))
	}

	var result T
	if err := json.NewDecoder(resp.Body).Decode(&result); err != nil {
		return nil, fmt.Errorf("failed to decode response: %w", err)
	}

	return &result, nil
}
```

**Blocking.** Remove the `fmt.Printf()` call. Like `fmt.Println()`, it writes to stdout, which corrupts the JSON-RPC stream and breaks a STDIO server. Name stderr explicitly, and add `os` to the imports:

```go
fmt.Fprintf(os.Stderr, "requesting %s\n", url)
```

`fmt.Fprintln(os.Stderr, "Processing request")` does the same job for a fixed message.

**Approved as written.** The type parameter `T` lets one function serve every National Weather Service response type. The function builds a GET request with the caller's context, sets the `User-Agent` and `Accept: application/geo+json` headers, sends it through `http.DefaultClient`, and decodes the JSON body into `T`.

Error handling covers four cases. Failures in creating the request, sending it and decoding the body each wrap their cause with `%w`. Any status other than `http.StatusOK` yields an error that reports both the status code and the response body.